**Which credential does a self-hosted worker use for Claude Managed Agents when the account is on Claude Platform on AWS?**

You have two options, and both come from AWS. The worker on a self-hosted environment can authenticate with AWS IAM, signing its requests with SigV4, or it can use an API key generated in the AWS Console. It does not use an environment key. If you create an environment key in the Claude Console, the Claude Platform on AWS endpoint won't accept it. Worker authentication is one of three areas where Claude Platform on AWS departs from first-party Claude Managed Agents, so skip any environment-key step in setup instructions written for the first-party service.